A consultancy runs the same agent-inventory script for three clients, each hosted differently. Farah maintains three near-identical copies and wants to pull the shared parts into one file.

The script uses Get Agent, the beta Managed Agents endpoint that retrieves an agent by ID. Its example calls for the Claude API, Claude Platform on AWS and Google Cloud (Anthropic managed) all send the same two headers, so these belong in the shared file:

```bash
-H 'anthropic-version: 2026-10-21' \
-H 'anthropic-beta: managed-agents-2026-04-01'
```

The URL and authentication stay per client. The Claude API example calls `api.anthropic.com` with `Authorization: Bearer $ANTHROPIC_API_KEY`. The Claude Platform on AWS example calls `aws-external-anthropic.$AWS_REGION.api.aws` with SigV4 signing. The Google Cloud example calls `claude.googleapis.com` with a bearer token from `gcloud auth application-default print-access-token`.